**A colleague told me that just seeing a specific patent in a triage memo can matter legally later. Does Anthropic's FTO skill say that too?**

It does. The `fto-triage` skill in the claude-for-legal ip-legal plugin tells Claude always to flag willfulness risk, whatever else the triage found. Its reasoning is that once the triage surfaces a specific patent, the company has knowledge of it. Proceeding with the product without further counsel review can then support a willfulness finding and enhanced damages under § 284. The memo template has a dedicated "Willfulness note" for this, and the skill says patent counsel should document the path forward. It adds that a formal freedom-to-operate opinion and counsel's judgment, not the triage, inform the decision to launch, design around or license.